**Decision guide: giving DPA positions to the privacy-legal plugin**

Part 2 of the cold-start interview in the privacy-legal plugin (Anthropic's claude-for-legal repository) spends 3-4 minutes on negotiating positions for data processing agreements (DPAs). The `/dpa-review` skill later redlines every inbound DPA against the standards, fallbacks and never-accepts captured here, so the interview cautions that wrong positions produce wrong redlines every time.

**Are your positions already written down?**

- *Yes.* The skill first asks for a DPA template, a DPA negotiation playbook or a fallback-positions memo. It directs Claude to read the document, extract the positions, confirm what it found and skip the detailed questions that the document answers.
- *No.* Say "no" and the questions come one at a time. By the skill's own observation, most privacy teams have positions but rarely record them. A user who uploaded no playbook is offered, at the end of Part 2, a standalone DPA playbook built from the same captured content and formatted to circulate to the team or hand to a new privacy hire.

**Do customers send you DPAs?** Then you answer as a processor. The questions cover your own standard DPA versus customer paper, a SOC 2 report versus on-site audits, and the shortest breach notification window you have accepted. They continue with whether customers get notice of subprocessors or a veto over them, whether you can commit to a data region, and how many days deletion takes on termination and whether you certify it.

**Do you send DPAs to vendors?** Then you answer as a controller. The topics are the same with the polarity reversed, so each one concerns what you require from vendors.

Part 2 ends by asking for the one term in a DPA that is an automatic reject.